Eleven models reason between tool calls with available status in the Messages API on Amazon Bedrock (not the bedrock-runtime listing): Claude Haiku 5.5, Sonnet 5, Sonnet 5.5, Opus 4.7, Opus 4.8, Opus 5, Opus 5.5, Mythos 5, Mythos 5.1, Fable 5 and Fable 5.1. A team that prefers Claude Haiku 4.5 there must use the beta along with extended thinking, which is deprecated. This between-calls reasoning is known as interleaved thinking.